**Q: Claude Code is halfway through a long answer and I'd like to push the whole thing to the background. Last time I typed `/bg` mid-reply, the answer just vanished. Do I have to wait for it to finish first?**

You don't need to wait on Claude Code 2.1.153 or later. That release, dated May 28, 2026, changed what `/bg` does when you run it while Claude is responding: the response continued in the background session instead of being dropped.

The lost answer you remember matches the earlier behavior, in which the in-progress response was dropped. Run `claude --version` to see which version you have before relying on a mid-response `/bg`.